Ten distinct attestation changes within a sliding hour is an illustration, not a recommendation for every organization. What counts as too many edits by one person depends on your usual Security posture activity, so study it and set both numbers accordingly in your SIEM (security information and event management) system. The values 10 and 1 hour appear in Anthropic's sample burst rule over Compliance API Activity Feed activities:

```sql
type == "org_security_control_attestation_updated"
AND actor.type == "user_actor"
| group by organization_uuid, actor.user_id over a sliding 1 hour of created_at
| where count(distinct id) >= 10
```